Halfway through ticking options in one of Claude's multiple-choice questions, a data analyst named Tomás gets pulled into the hallway. Later he finds the dialog gone and Claude Code further along in cleaning his dataset. He wonders whether his half-finished answer was thrown away.

It was kept. Tomás had set Claude Code's `askUserQuestionTimeout` setting, which closes an unanswered question from the `AskUserQuestion` tool after the chosen period with no input. When that period runs out, the dialog closes by itself and submits whichever options he had already selected. It also tells Claude that he may be away from his keyboard. Claude then proceeds on its own judgment and can ask the question again later.

Without that setting, the question would have stayed open until Tomás came back and answered.